Billing from AWS, operation by AWS and requests signed with your own AWS credentials are the marks of one way to run Claude Managed Agents: the beta on Amazon Bedrock. A developer taking this route should know that the other guides for the feature are about the Claude API, so the Bedrock differences need a look first. Once set up, the SDK client directs its calls to Amazon Bedrock at `https://bedrock.{region}.amazonaws.com/anthropic`.